CSV performance exports are "the common path today" for ad work in Anthropic's Small Business plugin, according to the plugin's connector map, which lists them as the zero-connector fallback. TikTok Ads is the platform with a native connection. An owner who advertises elsewhere can have the `build-connector` skill create a Zapier connection to that platform. The skill that uses these paths, and that can optionally draw on Canva, is `ad-manager`.